**Q: I'm a product manager with no design background. Does Claude Design only produce static pictures, or can I get something engineers can use?**

It goes beyond static images. In Claude Design you can describe a UI and get a working interactive prototype. You can also design microsites and landing pages, which are polished single-page sites.

To revise something, annotate the design with inline comments directly on the canvas and ask Claude to implement the changes. When it's time to hand off to engineering, export the design intent for use with Claude Code or your team's existing development workflow.

Results match your brand when your organization has set up a design system first. Without one, the output is functional but generic.